**Decision guide: which exporter and endpoint to use for Claude Code metrics**

Claude Code sends OpenTelemetry metrics through an exporter selected with `OTEL_METRICS_EXPORTER`. The Claude Code ROI guide by Kashyap Coimbatore Murali uses two values, and the right one depends on the goal.

**Is the goal to check that telemetry works?** Use `console`. Set `CLAUDE_CODE_ENABLE_TELEMETRY=1`, `OTEL_METRICS_EXPORTER=console` and `OTEL_METRIC_EXPORT_INTERVAL=1000`, run `claude -p "hello world"`, and confirm that metrics appear in the terminal. Murali describes this output as just debugging.

**Is the goal to measure return on investment?** Use `otlp`, which sends metrics to an endpoint. The guide says real ROI measurement needs Prometheus for its dashboards, historical data and executive-ready visualizations. Its configuration, applied before running `claude`, is:

```bash
export CLAUDE_CODE_ENABLE_TELEMETRY=1
export OTEL_METRICS_EXPORTER=otlp
export OTEL_EXPORTER_OTLP_PROTOCOL=grpc
export OTEL_EXPORTER_OTLP_ENDPOINT=http://localhost:4317
```

**Where does the receiving infrastructure run?** The endpoint value depends on the answer. The guide lists these common choices:

| Infrastructure | Endpoint |
|---|---|
| Local development | `http://localhost:4317` |
| Kubernetes | `http://otel-collector.monitoring.svc.cluster.local:4317` |
| AWS | The team's Application Load Balancer endpoint |
| DataDog | `https://otlp.datadoghq.com` |
| Honeycomb | `https://api.honeycomb.io:443` |

**Does the endpoint require authentication?** If it does, also set the headers variable with a bearer token. If it does not, leave the variable out.

```bash
export OTEL_EXPORTER_OTLP_HEADERS="Authorization=Bearer your-token"
```